# Troubleshooting: Microsoft Foundry refuses Claude for M365 requests

**Applies to:** the Claude for M365 add-ins (Excel, PowerPoint, Word, Outlook) on the Foundry direct path, where the add-in calls your Microsoft Foundry resource either with the resource API key or keyless, using each user's Microsoft Entra ID token.

## Symptom: HTTP 401

On Foundry the chat pane reads "Your organization's Foundry setup didn't allow this request (HTTP 401)." Different wording indicates a different connection. An LLM gateway says "Your organization's gateway didn't allow this request (HTTP 401).", Vertex AI with `gcp_base_url` says "Your organization's Vertex gateway didn't allow this request (HTTP 401).", and all other connections say "Authentication failed. Please sign out and sign back in."

**API key:** regenerate the key in Azure Portal under Keys and Endpoint.

**Keyless:** confirm that the Entra app has the Azure Cognitive Services `user_impersonation` permission with admin consent, and that `entra_scope` has exactly this value:

```text
https://cognitiveservices.azure.com/.default
```

**Still failing with Entra ID sign-in:** the add-in renews that sign-in silently, and renewal might have stopped working. Once the checks find nothing wrong, log out, select Authorize access if it is shown, and select Continue on the form for your connection type. Logging out deletes saved Outlook conversations, so leave this step until the checks are done.

## Symptom: 403 Forbidden or "Access denied"

The credential is valid here, but it lacks permission.

- Review the Foundry resource's networking rules.
- With an API key, confirm that the key belongs to the right resource.
- With keyless sign-in, confirm that the user holds the Cognitive Services User role on the resource.